The `compaction_control` parameter of the Claude Agent Python SDK makes an agent resume from a summary, with its earlier messages cleared, after token usage exceeds a threshold. Some details get compressed or omitted in that summary. Highly iterative refinement, meaning a task where each step critically depends on exact details from all previous steps, is therefore listed in the November 24, 2025 Claude Cookbook tutorial as a case where SDK-based compaction should be avoided. The tutorial covers the SDK approach and recommends server-side compaction when the model is Opus 4.6.